**Choosing the outcome of a failed prefix check**

When a resent thinking block no longer matches the content it was written after, models differ: Claude Opus 5.6 returns a 400 error by default, while Claude Opus 5.5 may or may not. To decide the outcome yourself, send a beta Claude API setting inside `thinking.block_binding`, with the header `thinking-binding-controls-2026-08-01`. Go and C# developers will find it as `PrefixMismatchBehavior`, and PHP and Java developers as `prefixMismatchBehavior`. Its API name, used in this Python `thinking` argument, is `prefix_mismatch_behavior`:

```python
thinking={
    "type": "adaptive",
    "block_binding": {"prefix_mismatch_behavior": "error"},
}
```